**Q: When does the test-and-revise cycle in skill-creator end? Could it go on forever?**

It has stopping conditions. Anthropic's skill-creator skill, in the claude-plugins-official repository, tells Claude to keep iterating on a skill until one of these is true:

- The user says they're happy.
- The feedback is all empty, which means everything looks good, since the skill reads a blank review as approval.
- No meaningful progress is being made.

Until then, each round follows the same pattern: Claude applies improvements, reruns the test cases, waits for the user's review and reads the new feedback. The third condition means the loop can end even when some complaints remain.